A head of engineering has separate Slack rooms for releases, broken builds, crashes, staff feedback and customer tickets. She wants to see how another company assigned an AI a distinct job in each.

Kikoff, a fintech startup that helps consumers build credit, solve liquidity needs and achieve financial security, uses Claude Tag as first responder in triage channels across the company. Claude Tag is used by adding @Claude to Slack channels. Anthropic's "The Claude Tag guide for startups" (November 13, 2026) lists these Kikoff channels:

- **#deploys:** Claude decides what to watch after each release and flags anything it broke.
- **#alerts-ci:** when a build fails, Claude finds out why and proposes a fix as a draft PR.
- **#alerts-sentry-backend:** Claude takes the first pass on Sentry exceptions and crashes.
- **#dog-fooding:** Claude investigates what employees flag while dogfooding and tags the right owner.
- **#support:** Claude takes the first pass on support tickets.